An online store's agent can issue refunds and email customers. Its developer wants to test whether his code invalidates Claude's earlier reasoning, but he worries that replaying old sessions could send refunds twice or run up a surprise bill.

The `/claude-api preserved-thinking-migration` subcommand of the `claude-api` skill in Claude Code addresses both worries. It checks for history edits that invalidate `thinking` blocks on the Claude API, using test requests and session replays.

No tool runs during a replay, because each one sets `tool_choice` to `none`. The refund and email tools therefore stay idle. Each replay also asks for just a few output tokens.

The traffic is not free: test requests and replays are real Messages API requests, charged at the model's normal rates. Before sending any, the skill tells him the cost and waits for his approval.